Running Bash commands or file operations in the Claude API's code execution tool became possible with `code_execution_20250825`; the legacy `code_execution_20250522` before it is limited to Python. Calling tools programmatically from within the sandbox was introduced by `code_execution_20260120`. Having the per-cell time limit disclosed in the tool's description is what `code_execution_20260521` contributes. Each value is set as the `type` of an entry in `tools`.